Workload identity federation rules in a Claude API organization point at a target, a named identity that stands for a workload and not for a person. That target is called a service account, returned by the API as a `ServiceAccount` object. It amounts to identity only (name + org), so anyone looking for where authorization is set should look at what references it: the federation rules.